A key from another organization, meaning one not owned by the session's organization, cannot even read Managed Agents resources from a `limited` cloud sandbox in Claude Managed Agents (beta). Reads of agents, sessions, environments or deployments return 403. Requests that read or archive vaults or vault credentials also return 403, as do reads of memory stores, memories or memory versions. These Claude API errors reach sandboxes in stages from December 14, 2026.